Priya runs IT for a logistics company and keeps its Slack setup for Claude in Terraform. Reading the attributes of a connected workspace, she finds a nested block with one entry per setting and wonders whether she can write values into it.

She cannot. In the Anthropic Terraform provider, which is in public beta, the `anthropic_beta_claude_tag_slack_workspace` resource represents a Slack workspace that the organization has connected. Its nested `sources` schema has an entry for each of several settings, among them these four:

```text
sources.guest_policy
sources.instructions
sources.model
sources.reply_mode
```

The attributes listed under these entries are read-only, so Priya can read them but does not set them. A setting that she wants the workspace to keep, such as `model` or `guest_policy`, belongs in the resource's `settings` instead, because the first apply clears a stored `model` or `guest_policy` that `settings` leaves out.